**Q: Experienced user here. In the clinical trial protocol skill's metadata, what goes in `waypoint_files`, and where does the enrollment number come from?**

The example for `waypoints/02_protocol_metadata.json` in Step 4 of Anthropic's clinical trial protocol skill maps three keys to the three section files, and it fills the enrollment figure from the sample size work:

```json
{
  "enrollment_target": "[from sample size calculation: adjusted_n_total]",
  "regulatory_pathway": "[IDE or IND]",
  "waypoint_files": {
    "foundation": "02_protocol_foundation.md",
    "intervention": "03_protocol_intervention.md",
    "operations": "04_protocol_operations.md"
  }
}
```

So `enrollment_target` takes the `adjusted_n_total` value produced by the sample size calculation. The `regulatory_pathway` field holds either IDE (Investigational Device Exemption) or IND (Investigational New Drug). The `foundation`, `intervention` and `operations` keys point to the files written in Steps 2, 3 and 4 respectively.